Credentials at an online tutoring company reach the cluster through an automated sync, always under the same object name. The developer of its lesson-planning assistant has a replacement to roll out and nothing to rename, so it isn't obvious what will make the running pods use it.

In a Claude Enterprise MCP tunnel, the tunnel client reads its connect token at startup, so the pods need a restart. On a Helm install where a secrets tool writes the token into the Secret, keep that Secret and use the `tunnel.tokenVersion` value:

1. Have the tool write the new token, and confirm that the Secret holds it.
2. Change `tunnel.tokenVersion` to any new value and apply the change. This restarts the pods.
3. Wait until no old pod is left and each new pod is Ready, meaning connected to Anthropic.

The old token stays active until no install uses it.